Two mistakes can leave you without a good database backup when you upgrade self-hosted Claude Managed Agents. One is continuing after an error. A backup run that reported any error produced nothing usable, so the upgrade waits until you have corrected the problem and taken the backup again, and you can then test that the result loads. The other is reusing a file name, which replaces the file that had that name. This happens because `age`, the tool that encrypts the dump, overwrites existing files, so pick an unused name each time.